Moving a value onto the request, or sending that request without streaming, solves a specific problem in four Claude SDKs: TypeScript, C#, Java and Ruby. The problem is a setting that was configured for a backup model but has no effect while the response streams. In these languages a stream honors only `model` and `speed` from that per-model configuration. The configuration is called a fallback entry, part of the beta client-side fallback middleware that retries refused requests on listed models.